A bookkeeper-turned-developer is making an invoicing assistant for freelancers. Her payments vendor hosts a server that offers tools such as "list unpaid invoices," and she has sketched a week of work on a go-between program that would talk to it on Claude's behalf.

The vendor's server speaks the Model Context Protocol (MCP), so the MCP connector on Claude Platform removes that week. This beta feature lets a Messages API request reach a remote MCP server directly, with no MCP client to write. She lists the server in `mcp_servers`, adds a matching `mcp_toolset` entry to `tools`, and picks a supported model such as `claude-opus-5-6`.

One condition decides whether it applies: the server has to be publicly exposed through HTTP. The vendor's hosted server qualifies. A local server that communicates over STDIO (standard input and output) cannot be connected directly.